Marcus administers Claude add-ons for a design agency through a C# tool and a few shell scripts. He started during the preview period, and after updating he finds that the call and the command that change who gets an add-on installed no longer exist under their old name.

These are plugins. Anthropic C# SDK 13.21.0 (2026-12-14) added support for plugins and plugin marketplaces outside beta. The beta plugins methods and commands stopped sending the `ce-plugins-2026-09-01` beta header, which the API no longer needs.

In the SDK libraries and the CLI, the beta method and command that write a plugin's installation setting were renamed from set to update, the name they have outside beta. Marcus renames those calls. He also removes any use of `organization_member` as a target, because an installation setting's target lost that variant.